A dashboard at Tomás's translation agency has gone blank overnight. Before he digs through the application code, he wants one terminal command that shows whether his organization's Claude usage numbers still come back at all.

The dashboard reads from the legacy Get Messages Usage Report endpoint, so the smallest test is a direct curl call to the Claude API:

```bash
curl -G https://api.anthropic.com/v1/organizations/usage_report/messages \
    -H 'anthropic-version: 2026-10-21' \
    -H "Authorization: Bearer $ANTHROPIC_API_KEY" \
    -d 'starting_at=2024-10-30T23:58:27.427722Z'
```

The call has two headers and one query parameter. `starting_at` selects time buckets that start on or after the given timestamp. With nothing else set, `bucket_width` defaults to `1d` and the response holds up to 7 daily buckets. Tomás is repairing an existing integration; new ones should use `GET /v1/organizations/analytics/usage` in the Usage and Cost Analytics API instead.